A data analyst at a publishing house wants Claude to connect to an MCP server that sits on the company's private network. He has heard there is a way to do it but cannot tell who in the company sets it up or where the setting lives, so he asks a colleague on the platform team.

She explains that the feature is MCP tunnels, which Anthropic made available as a research preview for API accounts on May 19, 2026. Managing tunnels is a job for organization admins, and they do it in the Claude Console, where MCP tunnels appears under Manage. The analyst is not an admin, so his request should go to someone who is. One condition comes first: the publishing house needs to request access to the research preview.